A wedding photographer has been booked for a job in another city and needs somewhere to stay for three nights. She already uses Claude for her planning and wonders whether a tool exists there for finding a room and reserving it, ideally without paying for the tool itself.

FlyBest Hotels — AI Travel Booking fits that need. It is a plugin listed in the Claude marketplace on claude.com, and its purpose is to let users search and book hotels for a trip. Its listing states that it is free to use. She can find it at https://claude.com/marketplace/plugins/flybest-hotels-ai-travel-booking. The plugin covers both parts of her task: searching for hotels for the trip, and booking the one she chooses.